`RawJSON()` is a method on response structs in the Anthropic Go SDK, and it returns the whole Claude API response as a raw JSON string. It differs from `Raw()`, which is called on a single entry such as `message.JSON.ID` and covers one property. The variable `message` below is a response struct, for example the value produced by `client.Messages.New()`.

```go
body := message.RawJSON()
```